A file object describes a file stored through the Claude Files API, and an upload returns one. Its `type` is `"file"`, its `id` identifies the file in later requests, and `downloadable` is `false` for any file the developer uploads. The other fields are `filename`, `mime_type`, `size_bytes`, `created_at` and `expires_at`.

```json
{
  "id": "file_011CNha8iCJcU1wXNR6q4V8w",
  "type": "file",
  "filename": "document.pdf",
  "mime_type": "application/pdf",
  "size_bytes": 1024000,
  "created_at": "2025-01-01T00:00:00Z",
  "downloadable": false,
  "expires_at": null
}
```